**Kinds in the sec-default notice**

When Claude Code's sec-default mod holds a `tool.check` verdict over a person's plugin, its notice names the kind of verdict that stood. There are eight: `deny rule`, `ask rule`, `<event> hook's ask`, `<key> setting's ask`, `<plugin>'s ask`, `ask cap`, `permission prompt` (an ask that names nothing) and `refusal` (a deny that names no rule). Only `deny rule` and `ask rule` carry the words `in your settings` and a rule. Plugins that the engine ran as one batch are named together in the engine's form, such as `audit+easy`.